A developer behind a recipe-suggestion app has always sent a setting that makes Claude's answers more varied, so that users don't see the same pasta dish every night. After switching the app to Claude Opus 5.6, every call to the Claude API fails with HTTP 400, an `invalid_request_error`.

The cause is the sampling parameter. `temperature`, `top_p` and `top_k` each produce a 400 on these models:

- Claude Opus 5.6, Opus 5.5 and Opus 5
- Claude Sonnet 5.6
- Claude Fable 5, 5.1 and 5.2
- Claude Opus 4.8 and Opus 4.7

The fix is to remove the parameter from the request. If the app sends more than one of the three, all of them have to go. A 400 is not retryable, so resending the same body keeps failing until the field is deleted.